Lift status, snow reports and ticket sales each have their own folder in a ski resort's website code. The lone developer types requests to `claude-opus-5-6` the way he thinks of the project: "look at the report file". Two folders hold a `report.py`.

His assistant gives Claude the text editor tool (`str_replace_based_edit_tool`, type `text_editor_20250728` for Claude 4 and later models), whose commands carry a `path` naming the file to act on. File paths should be stated clearly in the prompt when needed, especially when the work involves multiple files or files in different directories.

"Review my helper file" is the less helpful kind of request. "Can you check my utils/helpers.py file for any performance issues?" is better, because it supplies the directory, the file name and the thing to look for. For the resort, the rewrite would be: "Can you check my snow/report.py file for any performance issues?"